Kwame has joined a team that maintains a large front-end app, and he wants to see how the UI folder is laid out. He also wonders whether pointing an assistant at a whole folder will pull in the code from every file.

In Claude Code, the `@` symbol can reference a directory as well as a file:

```text
What's the structure of @src/components?
```

A directory reference shows the file listing, not the contents of the files. That suits Kwame's question about structure, but he shouldn't assume that the code inside `src/components` has been included. When he wants a particular file's content in the conversation, he references that file with `@` directly, and it is included if it fits the Read tool's token limit (25,000 tokens by default) and isn't a text file larger than 256KB.